**I created a webhook for `user_profile.enforcement_action_opened` with the Python SDK and nothing ever arrives. Did the create call fail?**

Probably not. Anthropic doesn't send `user_profile.enforcement_action_opened` or `user_profile.enforcement_action_resolved`, even though organization webhooks (beta, Claude API) let you register for both. To receive other events, list their types instead:

```python
client = anthropic.Anthropic()

endpoint = client.beta.organization.webhooks.create(
    url="https://example.com/anthropic-webhooks",
    name="Key alerts",
    enabled_events=[
        "external_key.failed",
        "external_key.recovered",
    ],
)

print(endpoint.id)
```

A successful create returns the new endpoint along with its `signing_secret`. Save the secret securely, since your receiver needs it to verify deliveries and later get or list responses leave it out.